The signing secret, request headers, endpoint address and blocked prompt message for Inference hooks cannot be read from the Compliance API's effective organization settings, and the configuration reported there does not account for roles excluded from inspection. That configuration appears under two conditions together: an endpoint is saved, and `inference_hooks_enabled` is true. If the response lacks it, Inference hooks are inspecting no prompts. The entry to look for is `inference_hooks_configuration`.